**An admin wants no linked media in the organization's Claude requests**

Suppose an organization admin on Claude Platform on AWS decides that pictures and PDFs should no longer reach Claude as links. One Claude Console toggle does this, and it is also present for the Claude API and Claude Models on Google Cloud (Anthropic managed), though nowhere else. A test run right after flipping it may not yet show the effect, because applying the change can need up to an hour. The admin opens the **Capabilities** page (platform.claude.com/settings/capabilities) and turns off **Allow images and PDFs by URL**.